Content heading into Claude gets inspected, while the final answer heading out to the application currently doesn't. In a Claude Enterprise organization, the AI security server (an HTTPS service that returns allow or deny) gives a verdict on a returning tool result before Claude works with it, and on every governed inference request ahead of inference. The once-per-request check is the `prompt` event of Inference hooks, enabled by the default-on setting **Check prompts and tool calls**.